**Q: I heard long conversations load faster now for everyone using Claude Code in VS Code over SSH. Is that right?**

Only partly, because the speedup came with conditions. Claude Code 2.1.334 (December 1, 2026) improved how fast long conversations finished loading in remote VS Code windows, meaning SSH, WSL and containers. It applied on Pro and Max plans, and only with no mods installed.

If you are on Pro or Max, work in an SSH, WSL or container window and have no mods installed, that improvement covered your setup. If you are on a different plan, or you have a mod installed, you fall outside the conditions that the release stated for it.